**Creating an enrollment link on Claude Platform on AWS**

*I've seen `action_urls` with `enroll_end_user` used to make Verification Portal links. We're on Claude Platform on AWS. Same request?*

No, Claude Platform on AWS uses a different endpoint for enrollment links, which let an end customer link their user profile to their Anthropic organization. Put the user profile's ID in this path and include the beta header:

```
POST /v1/user_profiles/{id}/enrollment_url
anthropic-beta: user-profiles-2026-08-18
```

This replaces `POST /v1/user_profiles/{id}/action_urls`. The request takes no body, so there is no `action.type` to set. The response carries the same two fields you'd read from the other endpoint: `url`, the link for the end customer, and `expires_at`, the time it stops working.